Reused risk text and a freshly written thesis share one part of the report that Anthropic's initiating-coverage skill assembles. The risk material is the Task 1 research document's Risk Assessment, converted to Word with markdown marks like `##` and `**` stripped out. The new material is an 800-1,200 word argument based on all the analysis, placed under a level 2 "Investment Thesis" heading. Together they form Section 1 of Task 5's Phase B, under the level 1 heading "Investment Thesis & Risks".